**My update fails with `bundle_attachment_not_supported`, but I listed the Bundle's targets and see only ordinary Slack channels. What am I missing?**

Probably an attachment that the list doesn't show. A Bundle target records a Bundle attached to one Slack channel or workspace, and most unsupported attachments have no target at all. An attachment to a project, or to an Enterprise Grid as a whole, can therefore stay invisible in that list.

While such an attachment exists, the Claude Tag API (beta, Claude Enterprise organizations only) permits one change to the contents: deleting the Bundle's credentials. Any other change to its instructions, repositories, plugins, credentials, or domain entries returns `400` with `bundle_attachment_not_supported`. Ask someone who can change the Bundle in claude.ai to make those edits.